An aquarium's exhibit-caption tool runs inside a private network, where an internal address already publishes the signing keys for its SPIRE tokens. The developer intends to give Anthropic that address so it can look the keys up.

An internal-only address doesn't qualify. In Workload Identity Federation (WIF) with SPIFFE, a federation issuer in `discovery` mode has Anthropic read an OIDC discovery document for the trust domain. That endpoint must be at a publicly reachable HTTPS URL, and the URL has to satisfy Anthropic's URL field constraints.

In SPIRE, the component that provides the endpoint is the OIDC Discovery Provider. The developer exposes it publicly over HTTPS, sets SPIRE Server's `jwt_issuer` to its public URL, and registers that URL as the issuer's `issuer_url` for Claude API access. The other route is `inline` mode, where the JSON Web Key Set is registered directly.